**The update request for an organization webhook endpoint**

`POST /v1/organizations/webhooks/{webhook_endpoint_id}` is the Admin API update for an organization webhook endpoint (Claude API, beta). It can change `url`, `name`, `description`, `enabled_events`, and `state`. The `enabled_events` field, which names the event types the endpoint receives, is overwritten rather than merged. After this body, the endpoint receives only these two types, whatever it had before:

```json
{"enabled_events": ["external_storage.failed", "external_storage.recovered"]}
```

One exception applies: an empty list changes nothing, and the earlier event types remain. Include `anthropic-beta: webhooks-2026-10-07` on raw HTTP requests.